During code review at a fitness-tracking company, someone spots a C# helper that stamps an authorization header, a version header, and a beta header onto each call that registers the team's Google Cloud bucket with Claude. The reviewer wonders how much of it is needed.

For those calls, none of it. They are External Storage requests, where an External Storage is Anthropic's record of your bucket, and they belong to customer-owned storage in the Enterprise Frontier Safeguards (EFS) beta on Claude Platform. The Anthropic C# SDK sends the credential and `anthropic-version` by itself, and on External Storage requests it adds `anthropic-beta: efs-2026-10-01` too. The `ant` CLI and the Python, TypeScript, Go, Java, PHP, Ruby, and Rust SDKs do likewise.

One exception remains. Workspace requests that set `inference_data_privacy` don't get the beta header automatically, so the code passes `efs-2026-10-01` on those.